**Can I move an EFS bucket to a different organization later?**

*We might reorganize our Claude Console organizations next year. If I point an Enterprise Frontier Safeguards workspace at our bucket today, can the bucket follow us elsewhere?*

Plan on the answer being no. With Enterprise Frontier Safeguards (EFS, in beta on Claude Platform), your customer-owned bucket becomes tied to an organization once one of that organization's workspaces uses it. You should regard that binding as permanent.

The practical step is to settle which organization the bucket belongs with before you select it as a workspace's storage and save. If your future organization layout is still undecided, account for that now, since you shouldn't count on detaching the bucket and reusing it under another organization afterward.